**Getting a 404 from `/v1/organizations/apps/projects/{id}/tags`. The project ID is definitely correct. Why?**

A `404` from the Claude Admin API's Get Project Tags endpoint can come from two causes that have nothing to do with the ID.

First, the request may be missing the required beta header, `anthropic-beta: ce-project-tags-2026-10-09`. The SDKs and the `ant` CLI send it for you, so this mostly matters for hand-written HTTP calls such as curl. Add the header and retry.

Second, your organization may not have access to project tags. The Admin API for project tags is in beta for eligible Claude Enterprise organizations, and a request from an organization without access returns `404` even when the header is present.